**Long context prices applied to Claude Haiku 5.5**

Long context prices covered the Claude Haiku 5.5 requests in Anthropic's October 20, 2026 prompt cache test, because each request exceeded 100,000 prompt tokens. On a cached conversation of about 101,000 tokens, sent through the Messages API with the 5-minute cache, the prompt side of one request cost $0.063 USD after a system prompt edit and $0.052 USD after a top-level effort change. A request that read the whole conversation from the cache cost $0.005 USD.